**Q: I run people ops at a small company and saw a human-resources plugin in Anthropic's GitHub. What is it, and do I need Cowork to use it?**

The human-resources (HR) plugin in Anthropic's knowledge-work-plugins GitHub repository is a people operations plugin. It was designed primarily for Cowork, which is Anthropic's agentic desktop application, but Cowork is not the only place it runs: the plugin also works in Claude Code. Its README lists five areas that it helps with, namely recruiting, onboarding, performance management, policy guidance and compensation analysis. The README also says that the plugin works standalone with the input you give it, and that it does more when you connect tools such as your HRIS and ATS.